The tool database MCP server from Harvard MIMS, shown as `~~tool database` in the `start` skill of Anthropic's bio-research plugin, provides AI tools for scientific discovery. It is an optional server that is installed separately as a binary file. Installation consists of downloading `tooluniverse.mcpb` from https://github.com/mims-harvard/ToolUniverse/releases.